**Q: Some runs in my Claude app's eval finish suspiciously fast with a zero. Can I look through the results afterward and drop the weird ones?**

You can scrub anomalous zeros, but decide the rule before the scores exist. Pre-register it: write down the predicate that identifies an anomalous attempt ahead of the run, rather than picking attempts to drop once you can see how they affect the number.

An example predicate is an attempt that completed with score 0 at a wall-clock time and request count far below the task's normal floor. That matches the suspiciously fast runs you describe.

Then report both figures: the raw score with every attempt included, and the scrubbed score with the matching attempts removed. Readers can then see how much the scrubbing changed the result.